The toolset version `computer_toolset_20260801` enables computer use (screenshot, mouse and keyboard control of a desktop) in a Messages API request without any beta header. It takes a single entry in `tools`:

```json
{"type": "computer_toolset_20260801"}
```

The request also carries a user prompt that requires desktop interaction, and further tools are optional. Claude Opus 4.7, Claude Opus 4.6, Claude Sonnet 4.6 and Claude Opus 4.5 support computer use only through the earlier `computer_20251124` version, which does require a beta header. The toolset isn't currently available in Claude Managed Agents.